**Asking for a chart and getting none**

An epidemiologist asks Claude in Claude Desktop to chart weekly clinic visits, gets no drawing, and rebuilds the chart in a spreadsheet. Her organization uses Claude for Government.

The setting to check is **Inline visualizations**, under **Config > Product availability**. Release 2026.12.09.1 added it, off by default. It lets Claude draw charts, diagrams, and question forms. Her administrator turns it on, and she confirms her app version, because Claude Desktop 18.57950 and earlier versions don't draw them.

A colleague who works in Code on a Mac is affected too. Release 2026.12.16.1 extended **Inline visualizations** to cover the charts that Claude draws in Code on macOS and Linux, starting with Claude Desktop 19.28495.0. On those platforms and versions, the same setting governs his charts.